Checking where a task stands, under the Model Context Protocol (MCP) proposal SEP-1686 (created 2025-10-20), yields a result like this example from the proposal:

```json
{
  "jsonrpc": "2.0",
  "id": 3,
  "result": {
    "taskId": "786512e2-9e0d-44bd-8f29-789f320fe840",
    "keepAlive": 30000,
    "pollFrequency": 5000,
    "status": "submitted",
    "_meta": {
      "modelcontextprotocol.io/related-task": {
        "taskId": "786512e2-9e0d-44bd-8f29-789f320fe840"
      }
    }
  }
}
```

The party that sent the original task-augmented request, called the requestor, obtains this state by putting the `taskId` in `params` of a `tasks/get` request. The format reflects the experimental tasks feature shipped in the `2025-11-25` specification, and protocol changes after the proposal was finalized are not included.